**Q: What's a simple way to time how long Claude takes to start answering, and still get the token usage afterwards? I use the Python SDK.**

Stream the response and stop the clock at the first non-empty text. The Claude Cookbook's speculative prompt caching recipe measures time to first token with the Anthropic Python SDK like this:

```python
import time
from anthropic import AsyncAnthropic

client = AsyncAnthropic()
start_time = time.time()
first_token_time = None
async with client.messages.stream(
    messages=[full_message],
    model="claude-sonnet-5-5",
    max_tokens=4096,
) as stream:
    async for text in stream.text_stream:
        if first_token_time is None and text.strip():
            first_token_time = time.time() - start_time
            break
    response = await stream.get_final_message()
total_time = time.time() - start_time
```

`full_message` is the user message with your context and question. After the loop breaks, `await stream.get_final_message()` returns the full response, whose `usage` holds statistics such as `input_tokens`, `output_tokens` and `cache_read_input_tokens`.